A research editor doing a final pass on a chart package wants to know which few visuals can never be missing. Task 4 (Chart Generation) of the initiating-coverage skill, in Anthropic's financial-services repository, names four mandatory charts, each with a set format. `chart_03` shows revenue by product as a stacked area chart, and `chart_04` shows revenue by geography as a stacked bar chart; both use historical and projected data from the Task 2 financial model. `chart_28` is the discounted cash flow (DCF) sensitivity, drawn as a 2-way heatmap, and `chart_32` is the valuation football field, which plots valuation ranges as horizontal bars; both come from Task 3. The skill tells Claude not to skip any of the four, and checks that all are present before Task 5.